Moving an admin script over to Claude Platform on AWS, Mei finds a line reading `-H "Authorization: Bearer $ANTHROPIC_API_KEY"`. The script renames the place where her organization's Claude spans are exported. She has AWS access keys on hand and wants to know what should stand in for that line.

The call is Update a Telemetry Destination, which changes a telemetry destination (an OTLP/HTTP endpoint receiving OpenTelemetry spans). In the curl example for Claude Platform on AWS, no Anthropic API key is sent as a bearer token. Instead, curl signs the request with AWS SigV4:

```bash
--aws-sigv4 "aws:amz:$AWS_REGION:aws-external-anthropic" \
--user "$AWS_ACCESS_KEY_ID:$AWS_SECRET_ACCESS_KEY" \
```

The last part of the `--aws-sigv4` value is the signing service name, `aws-external-anthropic`. The `--user` option carries the access key ID and secret key, joined by a colon. The example also sends `x-amz-security-token` and `anthropic-workspace-id` headers, and it targets `https://aws-external-anthropic.$AWS_REGION.api.aws`.